**Design note: access and approvals for Claude's marketing connectors**

*Purpose.* A connector links Claude to a tool the team already uses. With connectors in place, Claude looks up channel numbers directly in a tool such as HubSpot, which removes the step of exporting and uploading them.

*Order of setup.* HubSpot and Amplitude come first. HubSpot supplies email results and campaign data for the launch readout, and Amplitude supplies sign-ups and product numbers for the Monday readout. Google Drive follows, bringing past launch decks, published posts and metric definitions. Teams that keep designs and templates in Canva can connect Canva as well.

*What Claude can reach.* In every connected tool, Claude acts through the user's account. Its access is therefore the same as that person's: what the user can reach in HubSpot or Google Drive, Claude can reach too.

*When Claude stops to ask.* Access and approval are separate questions. Depending on the user's permission setting, Claude asks for approval before taking an action such as saving a draft or changing a record.

*The exception to watch.* Scheduled tasks carry their own approval mode, and a newly created one may be set to act without asking. A marketer who is used to approving each record change in a chat should not assume that a scheduled Monday readout behaves the same way. The safeguard is to open each scheduled task after creating it and check which mode it has.